**A deleted profile with a zero credential count and no credential events**

Suppose the Claude Compliance API feed (`GET /v1/compliance/activities`) shows that a Claude Code agent proxy profile, a reusable access-policy bundle, was deleted, with a credential count of 0 and no individual credential deletion activities. Credentials may have been destroyed anyway. That is the pattern produced when the number of deleted credentials could not be determined, and it is marked by `deleted_credentials_unknown` being true on the `ccr_agent_proxy_profile_deleted` activity. Destinations and rules can go unreported in the same manner; for those, check `deleted_destinations_unknown` and `deleted_rules_unknown`.